An estimator cannot tell a fully checked bid/no-bid recommendation from a partly checked one unless the gaps are named, because the two read exactly alike. Preventing that failure is the purpose of `absent-is-not-zero.md`, a shared file in Anthropic's Claude for Manufacturing plugin. It is also why the plugin's `customer-inquiry-intake` skill, which reads incoming requests for quote, has its recommendation state what it could not check.